**Where to register a catalog of plugins for managed desktops**

After hosting a plugin catalog in a git repository or over HTTPS, an administrator still has to tell Claude Desktop on 3P where it is. The right place depends on how the app's settings are managed. If MDM or a bootstrap server delivers them, the catalog goes into the `allowedPluginMarketplaces` setting. Otherwise it's entered in the Enterprise Admin Console or in the app's own configuration window. The catalog being registered is called a plugin marketplace, and its file is `marketplace.json`.